**Does dot. Fit the Job? A Short Decision Guide**

dot. is a Claude marketplace plugin, listed on claude.com as "leaveadot", whose purpose is to gather feedback on anything a person builds in Claude. The questions below set common situations against the claims made in its listing.

*Where does the page to be reviewed live?* The listing names four places that dot. works with: Claude artifacts, Vercel previews, Lovable and v0. It then adds "or any URL", which extends the claim beyond those four.

*Is the work still undeployed?* The listing's first promise is "No deploy", so by its account a deployment is not a precondition for collecting comments.

*Will the reviewers be unwilling to register?* According to the listing, reviewers face no signup.

*Does the builder want to stay in one place?* dot. is described as needing no switching of tabs, and the listing says a user can ask Claude to check feedback or list projects without leaving the conversation.

*Do the tools cover the task?* The plugin offers three of them:

| Tool | What the user asks Claude to do |
|---|---|
| `create_review_link` | Make a review link, the shareable link through which reviewers comment |
| `list_projects` | List the user's projects |
| `get_feedback` | Check the feedback that has been left |

Each statement above about compatibility and convenience is the dot. listing's own description of the plugin.